Routing a request to a Claude model covered by the Platform Zero Data Retention terms comes down to two questions. Is the customer ("end customer") eligible? If that customer also serves Claude to customers of its own, is this request internal use? An eligible customer's request belongs in the workspace with zero data retention (ZDR), but for one that serves Claude onward, just the internal use qualifies. Its other requests, and all requests for ineligible end customers, belong in a separate workspace with 30-day retention.